**Q: If I deliberately skip one of the tool calls Claude requested, I just leave it out of my reply, right? There's no output to report.**

Leaving it out is wrong. The Claude API expects a `tool_result` for each `tool_use` block in the assistant turn, and that includes calls you chose not to run. Mark the skipped call with `is_error: true` and put a brief explanation in `content`.

A typical case is a batch run sequentially in which an earlier call failed:

```json
{
  "type": "tool_result",
  "tool_use_id": "toolu_02",
  "is_error": true,
  "content": "Not executed: the preceding write_file call failed."
}
```

Send this block in the same user message as the other results. For batched calls of the computer use tool or browser use tool, don't write your own wording, because each tool defines the exact text to return for skipped calls.